**Q: I'm new to this feed. A colleague ran a Smart Report on only part of the company. Where do I see which part?**

Look at the `claude_insights_report_triggered` activity that Claude's Compliance API returns from `GET /v1/compliance/activities`. A Smart Report is an aggregate analysis of organization usage, and three optional fields describe a directory-based scope.

`scim_group_ids` lists the directory groups the report was scoped to, and it is empty when the report covers the whole organization. `scope_attribute` names the directory attribute used, "department" or "cost_center", and is unset when the report isn't attribute-scoped. `scope_attribute_values` holds the values selected for that attribute exactly as your directory carries them (customer directory text), and it is empty when the report isn't attribute-scoped.